Sessions that a newer release of self-hosted Claude Managed Agents served may stop working once the server is back on 0.16.x or an earlier release. Your immediate step is to create a new session and work there. Whether the old session can ever be resumed depends on the error it reports. One error rules recovery out, because it marks a session that has ended for good: `unknown_error`.